A team running a recipe-sharing site already uses a login library for its other providers. To add a "log in with your Claude account" button, they swapped the library's code-for-token call with their own HTTP request. Logins work, so they assume everything is still being verified.

That assumption is unsafe with Sign in with Claude, a beta service whose behavior can change. When the library's token request is replaced with custom code, the library might skip two sets of checks. The first is Step 2, which checks `state` and `iss` on the callback from `auth.claude.com`. The second is Step 4, which validates the ID token, including its signature. In that case, the recipe site's back end has to make those checks itself: `state` and `iss` when the callback arrives, and ID token validation before it creates or links an account.